**Resolving a model alias and labeling models in the TypeScript Agent SDK**

An alias entry such as `haiku` stands for a specific model ID, in this case `claude-haiku-5-5`. With Claude Code v2.1.197 or later, that ID is available in `resolvedModel`, an optional field that may be `undefined`. API calls take the entry's `value`, while text meant for people is found in `displayName` and `description`.

```typescript
console.log(info.displayName, info.value, info.resolvedModel);
```

The `info` object above is a `ModelInfo`, the TypeScript Agent SDK's record for one available model.